**Q: Our engineers run Claude Code through Amazon Bedrock. I figured the August 2026 Compliance API beta picked those sessions up like any others. True?**

No. The beta of Compliance API coverage for Claude Cowork and Claude Code, which Anthropic announced on August 11, 2026, did not include sessions run on Amazon Bedrock. It likewise left out sessions run on Google Cloud's Vertex AI or Microsoft Foundry. Two further exclusions applied to Claude Code: the beta did not cover Claude Code on the web or Claude Code accessed through the Claude Platform. What the beta did cover, for Claude Enterprise customers, was Claude Code in the CLI and desktop app, along with Cowork on the desktop app, web, and mobile.